**Q: We call the Claude cost analytics endpoint directly today and may add AWS and Google Cloud later. Do the version and beta headers change per platform?**

They stay the same in the example requests. Get Cost By Dimension (`GET /v1/organizations/analytics/cost`) is a beta endpoint, and its examples for the Claude API, for Claude Platform on AWS, and for Google Cloud (Anthropic managed) all send this pair:

```
anthropic-version: 2026-10-21
anthropic-beta: analytics-usage-cost-2026-08-24
```

What differs between the three is the URL and the authentication. The Claude API example sends an API key as a bearer token, the Claude Platform on AWS example signs the request with SigV4, and the Google Cloud example uses a gcloud application-default access token as the bearer token.